**When a new scheduled-task artifact needs connector calls or downloads**

A new page that makes connector calls or offers file downloads declares runtime capabilities, and Claude will either request approval for them or be unable to add them. A new artifact that declares none can go out with no prompt, and it begins as private. This is how a Claude Code cloud scheduled task behaves in Accept edits mode, provided that its schedule or **Run now** started the run. Auto mode runs follow different rules. Cloud scheduled tasks in Claude Code remain in research preview.